The Claude API, Claude Managed Agents, the Claude Agent SDK, and the playground in the Claude Console are the four products paid for by the API credits included with Claude Max, Ultra, and Team plans. An application calling the Claude API and an agent built with the Agent SDK both qualify. Using these credits doesn't require adding a payment method to Claude Platform.